**Data written after the backup is at stake**

Picture a team that upgrades self-hosted Claude Managed Agents to 0.20.0, runs it for a week and then wants the earlier release again. The schema migration can't be reversed, so the team might have no option other than restoring the database backup, and that week of writes would be gone. This possible loss is the price of a rollback, and a rollback is also why the old settings, old images and old archive shouldn't be deleted while the new release is being prepared.